**Model profile: Claude Sonnet 5.5**

*Identifier.* `claude-sonnet-5-5`

*Launch.* Anthropic released Claude Sonnet 5.5 on September 28, 2026.

*Availability at launch.* The model was offered on five platforms:

1. The Claude API
2. Claude in Amazon Bedrock
3. Claude Platform on AWS
4. Claude Models on Google Cloud (Google managed)
5. Claude in Microsoft Foundry

*Compatibility with its predecessor.* Swapping the model ID was not always enough, because code written for Claude Sonnet 5 could break in five areas. The setting that turns off up-front thinking changed. Forced tool use was affected. Thinking blocks were tied to the model and the conversation. The earlier `computer_20251124` computer use tool was no longer accepted on the Claude API and Claude Models on Google Cloud (Google managed). The advisor tool narrowed the set of models it would take as advisors. An application that configures thinking, `tool_choice`, computer use, or an advisor should be checked against each area before the switch.

Platform matters for the computer use item. The restriction on `computer_20251124` named two of the five platforms, so a team deploying to several of them should test each deployment separately.

*Feature support added after launch.* On October 1, 2026, Dreams began supporting Claude Sonnet 5.5, together with Claude Opus 5.5 and Claude Fable 5.1. Dreams was a research preview when these three models were added, and a plan that relies on it should record that status.